**Our agent's version number didn't move after I edited tools on one of its sessions. Did the update fail silently?**

An unchanged version number is the expected result. In Claude Managed Agents, changing `tools` or `mcp_servers` with `sessions.update()` is a session-local override. It alters what that one session runs with, it does not create a new agent version, and it does not propagate back to the agent object.

So the stored agent still has its original tools and MCP servers, and a new session that references it starts from those. If you want the change on the agent itself, that is a separate operation: the agent update endpoint, `POST /v1/agents/{id}`.